The build machines at Rafael's architecture firm still run Node.js 18. A colleague has handed him a new tool server to deploy, and he asks whether the runtime has to be upgraded first.

It does if the server uses v2 of the MCP (Model Context Protocol) TypeScript SDK. SDK v2 requires Node.js 20+, where v1 required Node.js 18+. The template package.json in the v2 guide of Anthropic's mcp-builder skill is slightly more specific about the version, and it also sets the package type:

```json
{
  "type": "module",
  "engines": { "node": ">=20.3" }
}
```

A server built from that template declares Node.js 20.3 or later. Rafael can tell which SDK generation he received from the dependencies: v1 is `@modelcontextprotocol/sdk` and v2 is `@modelcontextprotocol/server`.